A community radio volunteer was handed a tiny one-CPU server and wants to try a playlist-notes agent on it. He wonders whether the hardware rules the idea out.

The Docker Compose stack for self-hosted Claude Managed Agents calls for a host with at least two CPUs, either x86-64 or Arm. A smaller host is handled with one setting: `CMA_SANDBOX_CPUS`, set to the host's CPU count when the `.env` file is created. `.env` is the file beside `docker-compose.yml` from which Compose reads the stack's secrets. On his machine, he adds this line to it:

```text
CMA_SANDBOX_CPUS=1
```

He then starts the stack with `docker compose up --build -d`. If the station later provides a machine with two CPUs or more, that host meets the requirement without the setting. Either way, the Compose stack is meant for development rather than production.